A marketing manager on a Claude Enterprise plan passed a single headline-writing skill to a coworker, Ravi, by name. Ravi was surprised: earlier items from colleagues had needed switching on, yet his notice in claude.ai said this one was already on.

That is expected under specific conditions. On an Enterprise plan, a skill shared on its own through **Share** can arrive turned on for a person the sharer names, even where the sharer's list shows the skill as a plugin. Security scanning must be on for the organization, and the skill's scan must pass with no warning. The recipient's notice then says that the skill is on, and Ravi can turn it off if he doesn't want it.

On a Team plan, anything shared stays off until the recipient turns it on, and so does anything that arrives only through a user group.